Token counts don't line up between two copies of a librarian's cataloging helper. One copy sends Messages API requests, the other runs on Claude Managed Agents, and both name the same Claude model. Neither says anything about how hard Claude should work.

One thing to check is the effort parameter, which trades thoroughness against token use. Leaving it out still produces a level. A Messages API request with no value runs at the model's default; for Claude Sonnet 5.5 on the Claude API, that is `high`. Managed Agents applies a default level too, but for some models it differs from the Messages API default.

The way to remove that variable is to name the level in both places: `output_config.effort` on each Messages API request, and `effort` on the agent's model object or in a session's model override.